`autoMemoryDirectory` is a Claude Code settings key that changes where auto memory is kept. Left unset, Claude Code stores auto memory per project in `~/.claude/projects/<project>/memory/`. Setting the key replaces that location with a directory you choose. Its value is a string holding a directory path, which must either be absolute or begin with `~/`.

```json
{
  "autoMemoryDirectory": "~/my-memory-dir"
}
```

When the key comes from project or local settings, Claude Code applies the same workspace trust rule it applies to hooks.